A museum educator tends to open every request to an AI model with three sentences of lead-in before mentioning her topic, and she rarely says what the finished piece should contain. She wants a tighter habit. Anthropic's article "Best practices for prompt engineering for 2026" gives four practices for explicit prompts, on the principle that a person should tell the model exactly what they want to see.

It recommends leading with direct action verbs such as "Write," "Analyze," "Generate" and "Create," and skipping preambles to get straight to the request. It also recommends stating what the output should include, not just what to work on, and being specific about quality and depth expectations. Applied to a gallery handout, the educator's prompt begins with "Write," names the exhibit, lists the parts the handout must have, and says how thorough each part should be.